**Adjusting data retention on a Claude Enterprise plan**

An organization on a Claude Enterprise plan can configure data retention through controls that come with that plan. Anthropic calls them custom data retention controls. The guide to setting them up is in the Anthropic Privacy Center (privacy.claude.com), among the Commercial Customers articles, and it carries the title "Configure custom data retention controls for Enterprise plans".